**`/doctor` progress and JSON error locations in Claude Code 2.1.326**

`/doctor`, a Claude Code command that produces a report of findings, was improved in version 2.1.326 (November 16, 2026) to share those findings while it worked. Previously it had stayed silent until the full report was ready. In the same release, the error for a settings file or `.mcp.json` file containing broken JSON began giving the line and column.